A product manager at a fitness-coaching startup notices that her app, which only creates and reschedules sessions, holds a Zoom permission that can also delete meetings and change settings for the whole account. She asks whether something narrower exists.

This is why Zoom has Granular OAuth scopes, according to the Zoom plugin's scopes architecture guide in Anthropic's knowledge-work-plugins repository. Classic scopes are broad: `meeting:write:admin` grants all meeting write permissions account-wide, including create, update, delete and settings. Granular scopes split that up. `meeting:write:meeting:admin` only creates or updates meetings, `meeting:delete:meeting:admin` only deletes them, and `meeting:write:settings:admin` only updates settings.

The guide applies the principle of least privilege, meaning an app requests only the granular scopes it needs. For her app that is `meeting:write:meeting:admin`, without the delete or settings scopes.